**Where does the `uprof_` ID go?**

*Got a user profile back from the Claude API. What is it exactly, and where do I put the ID?*

A user profile, part of a beta Claude API feature, is a record of an entity that your platform serves through the API. That entity can be an end-user of your product, or a company to which you resell Claude access. To attribute a request to that entity, send the profile's `id` in the `anthropic-user-profile-id` header:

```
anthropic-user-profile-id: uprof_...
```

Three kinds of request can carry this header: Messages requests, Message Batches requests and token counting requests. You get the ID by creating the profile with `POST /v1/user_profiles`.